Every Monday, a gym's operations manager copies attendance figures from an online dashboard into his weekly summary. He hands the job to Claude in Cowork and wonders how Claude will actually reach the figures, since they are on a website. Cowork's built-in browser handles that step. When a Cowork task needs a website, the browser opens in the side panel, and Claude does four kinds of things in it: it navigates, reads, clicks and types. Anthropic's announcement gives two examples of this work, filling in a form and pulling numbers from a dashboard. In the manager's case, the browser opens in the side panel, and Claude goes to the dashboard page and reads the attendance numbers there.